Cove, the visual AI workspace, saw three results from integrating Claude, according to its customer case study published on claude.com. Response times were 30% faster compared to previous solutions. Response accuracy and context understanding improved. Cove also achieved what the case study calls optimal performance by pairing best-fit Claude models to different use cases; the two models it paired were Claude 3.5 Sonnet and Claude 3 Haiku.